Over 600k pull requests a month receiving near-immediate reviews, and the capacity to efficiently process over 1 million root cause analyses (RCAs) a year: these are the two scale figures in Anthropic's case study titled "How Sentry built end-to-end bug fixing with Claude Managed Agents." Anthropic presents both as results that Sentry, the software monitoring platform and maker of the Seer debugging agent, achieved with Claude.